**Which errors should I handle when deleting an invite?**

*I'm adding error handling around the Claude API call that removes pending organization invites. Is there anything special beyond the usual HTTP failures?*

One specific code is listed. The Delete Invite endpoint, `DELETE /v1/organizations/invites/{invite_id}` (a beta organization endpoint), can return the error code `sandbox_egress_restricted`, which comes with HTTP status 403. You'll find that code in the response body, as the value of `error.details.error_code`. It isn't the only possible failure, though: like any Claude API method, Delete Invite can also return the general HTTP errors. Your handler should therefore cover both the `sandbox_egress_restricted` case and those general errors.